Someone who needs to understand the workflow of TechWolf's Content Studio plugin, choose which of its content skills fits a job, or begin setup for a new author or repository has a dedicated starting place. The Claude plugin marketplace listing names that entry point as the skill `content-studio`, which carries the same name as the plugin itself.